**Briefing: Brand Visibility on AI Platforms with the Ahrefs Plugin**

*What it is.* The Claude marketplace on claude.com carries an Ahrefs plugin described as "SEO & AI search analytics", where SEO means search engine optimization. Its stated reach covers traditional search and AI platforms alike. Monitoring brand visibility is one of four activities that it supports inside Claude, alongside keyword research, backlink analysis and rank tracking.

*The tools named for Brand Radar.* Nine of the plugin's listed tools begin with `brand-radar-`. Three measures each come in two forms, an overview and a history:

- Impressions: `brand-radar-impressions-overview`, `brand-radar-impressions-history`
- Mentions: `brand-radar-mentions-overview`, `brand-radar-mentions-history`
- Share of voice (sov): `brand-radar-sov-overview`, `brand-radar-sov-history`

Three further Brand Radar tools have no such pairing. One is named for AI responses, `brand-radar-ai-responses`. Two are named for citations, one at the level of domains (`brand-radar-cited-domains`) and one at the level of pages (`brand-radar-cited-pages`).

*How the listing describes the work.* Ahrefs analyses do not have to be run in separate conversations, according to the plugin's marketplace listing, which says that Claude combines several of them in one. The listing credits Claude with three things in the process. It asks clarifying questions, it cross-references data points, and it turns complex SEO metrics into what the listing calls "actionable insights". These statements are the listing's own description of the plugin, and the listing does not tie them to a particular Claude model version.